# How to attach your own AWS KMS key to a workspace on Claude Platform on AWS

These steps use the `anthropic_workspace` resource of the Anthropic Terraform provider (public beta) to attach a customer-managed encryption key (CMEK) for an organization on Claude Platform on AWS. CMEK has to be enabled for the organization first.

1. **Check the key's Region.** The organization's own key must be a single-Region key in the same Region as the Workspace.
2. **Check which AWS account holds the key.** A key outside the Workspace's AWS account can be attached only by updating an active Workspace, so in that case the Workspace has to exist and be active before the key is added.
3. **Read `compartment_id`.** This read-only attribute identifies the Workspace's encryption compartment. An AWS KMS key that isn't bound to a user profile references it in the key-policy condition, which scopes the key to that compartment.
4. **Update the key policy before attaching.** Claude Platform on AWS has no separate validation value. The key is validated against the Workspace's own `compartment_id` at the moment of attachment, so a policy that uses the compartment condition needs the value added beforehand.
5. **Set `external_key_id` to the key's ARN.** On this platform, the ARN is the value for an AWS KMS key. Because validation occurs on attachment, a key-policy problem comes back as an error on that request.

The attachment is permanent, since `external_key_id` is write-once.

Other setups differ in two ways. For organizations that are not on Claude Platform on AWS, the key configuration in the CMEK integration guide includes a separate value used during key validation. On GCP and Azure, Anthropic enforces the compartment binding automatically, so `compartment_id` need not appear in the key configuration.